Lucía, a freelance web developer, sent an extra instruction to Claude's cloud task from her terminal. The command returned almost at once with no answer from Claude, and she wonders whether anything went through.

That quick return is normal for `claude -p --cloud <session-id>` in Claude Code, which queues a message into a cloud session and exits without waiting for a reply. The sign of delivery is three lines of output:

```
Sent to cloud session.
Session ID: session_01HJKLMNOPQRSTUVWXYZ
View: https://claude.ai/code/session_01HJKLMNOPQRSTUVWXYZ?from=cli&m=0
```

The first line confirms the send, the second repeats the session ID, and the third is a claude.ai/code link. Lucía can open that link to view the session and see what Claude does with her message.